**Which conversation event has event info in Claude Enterprise audit logs?**

Of the three conversation events in Claude's Enterprise-only audit logs, just one has a listed event info field. Creating a chat (`conversation_created`) and deleting one (`conversation_deleted`) come with none. Renaming is the exception: the conversation's new name is listed as the field `new_name`, and the event is `conversation_renamed`. Even so, audit log exports identify chats by unique identifier, and chat titles and content can't be exported through them.